A freelance translator wants an invoice tracker with amounts followed by a currency label. The script that builds it runs without complaint, but Excel offers to repair the file.

Anthropic's xlsx skill, in the anthropics/skills repository, warns that nothing mends a malformed workbook. When the Python package openpyxl saves a file, certain mistakes are saved exactly as written, and Excel may then offer to repair it. The skill names three kinds:

- an unclosed quote in a number format, such as `'0.00 "USD'`
- a defined name starting with `=`
- duplicate or empty table headers

In the translator's tracker, the culprit is the first kind: the quote opened before `USD` is never closed. Because the save step passes these mistakes through unchanged, each one has to be written correctly in the script to begin with.